**Side-by-side budget scenarios in Claude chat**

Side-by-side budget scenarios are a use of chat in the Claude app. The user types a budget split and the thing that might change, such as a grant that could end, and Claude draws the scenarios as stacked bar charts next to each other. A toggle switches the charts between dollar amounts and percentages. This is a fast alternative to opening a spreadsheet, cloning the tab, adjusting the numbers and comparing, and it suits moments like the hour before a board call.